`npm run render` turns a generated deck into one JPG image per slide in Anthropic's Eval-Driven Agent Development workshop. For the `technology` task, the command is:

```bash
npm run render -- technology
```

The conversion from pptx, the deck's file format, to JPGs is done by `src/render.ts` through local Docker. A separate file, `src/parse-pptx.ts`, reads the pptx and extracts structural metrics from it.